**One pattern for a directory and its children**

To have Claude Code suggest a marketplace plugin both when a session's working directory is `infra` and when it's a folder nested below `infra`, the operator needs just one pattern. Writing `infra/**` works, but plain `infra` or `infra/` behaves in exactly the same way, since each pattern covers the named directory plus all that lies under it. This is a property of the `cwd` signal, the working-directory matcher in the `relevance.signals` object of a `marketplace.json` plugin entry.